The owner of a small print shop asks Claude for a quarterly tax estimate and forgets to mention how her company is legally set up. The setup matters, because incorporated businesses are taxed differently.

The tax-season-organizer skill in Anthropic's Small Business plugin tells Claude to assume a sole proprietor unless the user specifies otherwise, and to always state that assumption. Seeing it written out, the owner can correct it if her shop is a corporation. The skill's table of business types describes two corporate forms. S-corporation income flows to the owner's 1040 as W-2 wages plus K-1 distributions. A C-corporation files a separate corporate return, and self-employment (SE) tax, the Social Security and Medicare charge on self-employed profit, does not apply to it; payroll taxes apply instead.